Ten tools come listed with the Claude marketplace plugin that lets users build and launch tests and access customer insights. Five have "test" in their names: `ut___create_test`, `ut___launch_test`, `ut___test`, `ut___test_plan`, and `ut___test_summary`. Four others share the same prefix: `ut___accounts`, `ut___audiences`, `ut___check_approval_status`, and `ut___workspaces`. The remaining one, `x_amz_bedrock_agentcore_search`, is the only name without the `ut___` prefix. Together they make up the tool list of the UserTesting plugin for Claude.